# Design note: scheduling a change to `sshHostProgramsPreinstalled`

**Context.** For SSH remote sessions, Claude Desktop runs a remote server and Claude Code on the host. The `sshHostProgramsPreinstalled` key decides where those programs come from: administrator-installed copies in `/usr/libexec/claude-desktop-ssh` when it is on, and copies placed in home directories when it is off.

**Timing constraint.** Changing the key in either direction interrupts running work. Waiting for users to restart is no protection, because Claude Desktop can apply the key without a restart. Two rules follow: users hear about the change before it ships, and it ships when the hosts are idle. Evenings don't automatically qualify, since overnight runs count as work.

**Effect of turning it on.** The disruption comes when a device with the key on first connects to a prepared host. Claude Desktop ends the remote server it had started from the home directory, along with the work under that server. Any turn in progress is cut off. The conversation survives, and the user can resume it afterward.

Suggested notice to users:

> We are changing how Claude Desktop runs on our SSH hosts. Finish remote work before the change window and don't leave overnight runs going. An unfinished turn will be cut off, and you can resume the conversation later.

**Rollback plan.**

1. Announce a second idle window, because turning the key off interrupts work too.
2. Set `sshHostProgramsPreinstalled` to `false`.
3. Have users quit and reopen Claude Desktop.
4. Release device updates if they were held only for this key.

**Rollback limit.** After the reversal, Claude Desktop returns to putting both programs in home directories. Hosts that don't run programs from there, such as those with a `noexec` home mount, can no longer be used.